One OAuth app should serve both a developer's product and its MCP connector when the developer adds signing in with Claude, which is in beta. The reason is the `sub` claim, the user identifier in the ID token: every OAuth app gives the same person a different `sub`. With one app for the product and another for the connector, one person can end up with two accounts.